A support team that wants Claude to handle tickets, correct a chatbot's wrong answers, keep its knowledge current, and look through conversations, leads and phone calls needs a link between Claude and the support platform. For teams on Chatbase, that link is the Chatbase plugin listed in the Claude marketplace. Chatbase presents it as its official customer support MCP (Model Context Protocol) server and Claude connector, covering both the AI chatbot and the help desk in the team's workspace.